A travel agency's engineering lead must decide whether to spend time reworking their Claude support chatbot. It currently sends the full destination guides and booking terms with every customer question. He wants to know what would improve if only the relevant passages were sent.

That change is Retrieval Augmented Generation (RAG): information is turned into vector representations with an embedding model, and the parts relevant to the current query are retrieved. In support use cases, RAG has been shown to bring three benefits: higher accuracy, shorter response times, and lower API costs.

Those findings come with a condition: they apply to systems with extensive context requirements. The agency's large body of guides and terms fits that description, so RAG is a suitable candidate. The team can start from the worked example at https://platform.claude.com/cookbook/capabilities-retrieval-augmented-generation-guide.